**`client.beta.messages.batches.retrieve` (Python SDK)**

`client.beta.messages.batches.retrieve(batch_id)` is the Anthropic Python SDK call, in the `beta` namespace, that fetches one batch from the Message Batches API, which processes Messages requests asynchronously. The batch object it returns exposes `id`, `processing_status`, `created_at`, `ended_at` and `expires_at`. The Claude Cookbook batch processing example, published October 8, 2024, calls it to print a summary of the batch before reading any results.

```python
import anthropic

client = anthropic.Anthropic()
batch = client.beta.messages.batches.retrieve(batch_id)
print(f"\nBatch {batch.id} Summary:")
print(f"Status: {batch.processing_status}")
print(f"Created: {batch.created_at}")
print(f"Ended: {batch.ended_at}")
print(f"Expires: {batch.expires_at}")
```